Product copy from a furniture catalog generator keeps coming back in the wrong tone, and its Java developer wants to investigate through traces. The application already owns an `SdkTracerProvider`, held in `tracerProvider`, and the team has decided on the `CONTENT` content mode for this client.

Both choices fit into one builder chain in the Anthropic Java SDK. The OpenTelemetry options begin from `OpenTelemetryOptions.fromEnv()`, which keeps what `fromEnv()` read. The provider is a top-level option, while the content mode sits one level down in the trace options:

```java
var envOptions = OpenTelemetryOptions.fromEnv();
var client = AnthropicOkHttpClient.builder()
    .fromEnv()
    .openTelemetry(envOptions.toBuilder()
        .tracerProvider(tracerProvider)
        .traces(envOptions.traces().toBuilder()
            .contentMode(OpenTelemetryContentMode.CONTENT)
            .build())
        .build())
    .build();
```

The three `.build()` calls finish the trace options, the OpenTelemetry options and the client, in that order.